Three sentences into a streamed reply, a Claude API response can still be declined. Safety classifiers check responses as well as requests, so the decline may come after the interface has displayed part of the answer. Code that assumes visible text means a completed answer misses this situation. Apps that stream need handling for it, and it is known as a streaming refusal.